**What ID do I pass to filter Claude usage to our federated identities? I can't find one anywhere.**

There isn't one to find. Federated identities have no tagged ID, so the `actor_ids[]` filter on the Claude API's beta `GET /v1/organizations/analytics/usage` endpoint can't target them. Select them by kind with `actor_types[]`:

```
GET /v1/organizations/analytics/usage?starting_at=2026-03-01T00:00:00Z&actor_types[]=federated_actor
```

That filter narrows the report to usage attributed to particular kinds of identity, and it accepts four values: `api_actor`, `federated_actor`, `service_account_actor` and `user_actor`. You can repeat it to include more than one kind. If you want to compare the kinds side by side, send `group_by[]=actor_type`, which breaks the token usage out per kind.